Retries built into the Claude API SDKs stand between a failed request and application code. If the SDK retries a request, the error reaches the application only once those attempts have failed as well. A Python `except anthropic.RateLimitError` branch for HTTP 429, for example, runs after any retries the SDK made. Not every error is retried: the SDK doesn't retry a request whose error arrives as an error event inside a stream that has already started.